Sometimes a conversation with Claude starts at one effort level and a developer wants a different one later on, without losing the prompt cache. Cached reads are priced well below regular input, at $0.25 against $10 per million tokens on Claude Fable 5.1, so keeping the cache valid matters for cost. The Claude Platform feature that allows a mid-conversation switch of effort while the cache stays intact is per-message effort.